Ruth runs the Slack channel for a hotel renovation project. Each Friday she assembles a status update by rereading the week's messages, and she keeps a sticky note listing whose sign-off is overdue so she can nudge them.

Both chores match the Claude Tag use case "Track projects and chase approvals". Claude Tag is Claude in Slack, and this use case is aimed at PMs, leads and anyone running a project channel. Claude posts standing status digests and follows up on sign-offs that have stalled. Ruth needs no connection, which in Claude Tag means an outside tool an admin links for the channel. An issue tracker such as Linear, Jira or Asana is optional. To stop asking every Friday, she can set the digest up as a routine, which turns the use case into a scheduled job.